**Worked example: one role, two requests, with Lusha Talent Sourcing**

This example follows a recruiter who uses Lusha Talent Sourcing, a plugin found in the Claude marketplace on claude.com. By its listing's account, the plugin helps users find best-fit talent, get verified contact details, and see who may be open to a move. It includes a connector, also called Lusha Talent Sourcing, whose connection goes to mcp-hr.lusha.com. It also includes skills, each described by what it does and when to use it. The two requests below are illustrations matched to those descriptions.

**First request.** The recruiter has a vacancy, pastes the job description into the conversation, and asks, "Who is available for this role?" Both actions match the listed uses of source-movable-talent, the skill that sources talent for an open position. A pasted job description is not the only way in. Had the recruiter simply described the position they were hiring for, or asked who is out there, the same skill would fit.

**Second request.** Some time later the recruiter has a saved candidate list and asks, "Has anyone on this list moved or been promoted?" The subject is now the list and no longer the vacancy, so the fitting skill is keep-a-list-live. Its listed job is to report what changed on a saved candidate list and to work the list. Asking what has changed, or asking to refresh or update the list, falls under the same skill.